**Code review: an approval handler for Managed Agents custom tools**

The pull request added approval handling for a Claude Managed Agents client. Custom tools are run by the application, and a call whose `evaluated_permission` is `ask` needs a confirmation first. The author summarized the handler's logic in the description:

```text
when the reviewer approves a call:
  1. send user.tool_confirmation (allow)
  2. if the request returned 200, run the tool
  3. send user.custom_tool_result
```

**Comment on the sequence.** Confirmation, then execution, then result is the right order. The gap is timing: an interrupt can close the call while the person is still deciding, and this handler would run the tool anyway.

**Comment on step 2.** A 200 proves nothing here, because confirming a closed call returns 200 as well. The distinguishing signal is the echo: the server repeats your `allow` on the event stream for a live call and sends no echo for a closed one. Since real users depend on this client, please gate execution on that echo.

**Comment on blocking.** Don't pause the whole loop while waiting. The echo can be held back until earlier calls from the same turn are done, so keep answering those calls in the meantime.

**Comment on history reads.** Wherever this client reads confirmations through `events.list()`, treat one as valid only when it has a `processed_at`.

**Comment on closed calls.** Add a check right before execution. If the call already has a result that this client didn't send, or its thread has ended, the call is closed and should be skipped.